Usage and Cost Analytics is a beta API on Claude Platform that returns historical figures: how many tokens an organization used and what that usage cost. Claude Console organizations and Claude Enterprise organizations can both query it. The caller picks the dimensions for the breakdown, for example model, workspace, API key, or the user or service account behind each request. For a Claude Console organization, the numbers are similar to those on the Console's Usage page and Cost page.